**"not found in this organization's hierarchy"**

"not found in this organization's hierarchy" is the 404 message from `GET /v1/compliance/organizations/{organization_id}/settings` in the Claude Compliance API:

```text
organization `91012d09-e48b-438e-a489-1bebfd8fa6f9` not found in this organization's hierarchy
```

By design it does not disclose whether the organization exists. The same body is sent when the key does not cover the organization, when `organization_id` is not a valid UUID, and when the endpoint is not enabled for the parent organization. Check the ID with List organizations. A confirmed ID that still gets 404 means the endpoint is not enabled; contact your Anthropic representative.